If a plugin or marketplace cloned by Claude Code contains pointer files where Git LFS (Large File Storage) content was expected, the cause is a change in version 2.1.274: these clones keep LFS files as pointers instead of downloading them. The content can still be retrieved from within the checkout, and the command that fetches it is `git lfs pull`.